**New to this. I assumed the first item in `response.content` is the answer text. Is that safe with Claude Opus 5.6 in Python?**

It isn't. A Messages API response holds a list of content blocks, and Claude Opus 5.6 can place `thinking` blocks ahead of the text. The first item might therefore not be a text block. Check each block's `type` and use the ones marked `text`:

```python
client = anthropic.Anthropic()

response = client.messages.create(
    model="claude-opus-5-6",
    max_tokens=4096,
    messages=[{"role": "user", "content": "Compare microservices and monoliths"}],
    output_config={"effort": "medium"},
)

for block in response.content:
    if block.type == "text":
        print(block.text)
```

The loop prints the text wherever it sits in the list. The `max_tokens` value of 4096 is a low output limit, so reconsider it before you reuse this code.